**`flagged_messages:read`: two routes to the token**

`flagged_messages:read` is the scope an access token needs on Claude Platform to read the messages a Safety Case lists, through the beta Safety Cases API. You can obtain such a token by CLI sign-in on your own computer, or by Workload Identity Federation when a workload does the reading. Getting it requires the admin role in your Claude Console organization. A token obtained for one workspace still covers all of the workspaces in its organization.